A mobile-app release assistant starts a build in the background, and five minutes later the compiler crashes. The developer has always reported tool errors with `is_error: true` and isn't sure how to report one for work that was first announced as in progress.

The assistant uses async tools on the Messages API (Claude Opus 4.8 and newer): the build call got a `tool_result` with `status: "running"`, and a later block delivers the outcome. For a crash, that later block can carry `status: "failed"`. It says that the call has ended with an error, and it's equivalent to `is_error: true`.

She picks one of the two fields, because a block can't have both `status` and `is_error`, even `is_error: false`. The `content` of a `failed` result must be non-empty text, so she describes the compiler error there. The wait tool, `wait_20261101`, stays in `tools`.